A furniture retailer's deployment diagram shows one box holding the browser, the agent code and the API key. The developer asks where the line should go, and whether moving it changes anything else.

With the browser toolset, in beta in the Claude Python and TypeScript SDKs, the code that calls the Claude API holds the API key and the conversation, so it runs outside the browser's container.

The split has a consequence. The tool runner and `tool_result` (`toolResult` in TypeScript) both run the toolset in the process of that calling code. The browser, now in another container, doesn't share the toolset's filesystem and has to be treated as a remote browser. The remote rules then apply. For example, the shipped path check, `BetaLocalFilePolicy` (`BetaNodeFilePolicy` in TypeScript), looks at the SDK process's filesystem and doesn't protect it.